**Managed settings for Claude for Government**

Managed settings are the configuration that an agency's IT team deploys to connect Claude Desktop to Claude for Government. There is no separate government app: agencies use the same Claude Desktop app that is used everywhere, and the managed settings make the connection. Until a device has received them, Claude Desktop on that device shows the regular claude.ai sign-in.